**Which Anthropic-specific headers does listing skills take?**

The Claude API's beta List Skills endpoint, `GET /v1/skills`, accepts three, and each is marked optional:

- `anthropic-version` is a string. The example requests send `2026-10-21`.
- `anthropic-beta` is an array of AnthropicBeta values.
- `anthropic-workspace-id` is a string. The example for Claude Platform on AWS uses it to pass the workspace ID.

Authentication is sent in addition to these. A basic call to `api.anthropic.com` pairs the version header with a bearer token:

```bash
curl https://api.anthropic.com/v1/skills \
    -H 'anthropic-version: 2026-10-21' \
    -H "Authorization: Bearer $ANTHROPIC_API_KEY"
```